An organization rolling out Claude Enterprise may want members to benefit from live work data immediately while it is still finding out how they will use that data. Letting Claude fetch a document or search a tracker delivers value without any ability to edit, so nobody has to settle yet what Claude may change in those systems. The setting that produces this result is read-only depth on a connector, the link through which Claude reaches another application.